An IT administrator, Kwame, maintains an internal wiki page for every add-on that the sales team uses with Claude. A colleague has asked for a plugin that connects to account agents, and Kwame needs the exact names of everything it exposes so that his entry is complete.

The plugin is Actively, listed in the Claude marketplace as "1:1 account agents for GTM teams". It provides 13 tools:

```
generate_smart_fields
get_agent_decisions
get_agent_decisions_sections
get_agent_memory
get_agent_memory_sections
get_bulk_agent_decisions
get_bulk_agent_memory
get_recent_account_activity
get_smart_field_schemas
get_workflow_instructions
list_workflows
lookup_accounts
search_agent_memory
```

Nine of the 13 names begin with `get_`. The other four are `generate_smart_fields`, `list_workflows`, `lookup_accounts` and `search_agent_memory`. The listing shows the tools by name only, so Kwame can copy the names from it but will not find their parameters there. The agents behind the plugin are Actively AI's always-on per-account agents.